**Which kind of credential did the API return?**

Code that handles Managed Agents vault credentials from the Claude API (beta) meets three kinds: OAuth for an MCP server, a static bearer token for an MCP server, and an environment variable. Each kind returns different fields, so the code has to identify the kind before reading them. The value to branch on is `type` inside the credential's `auth` object, which is `"mcp_oauth"`, `"static_bearer"` or `"environment_variable"` respectively. This inner value is separate from the top-level `type` of the `BetaManagedAgentsCredential`, which is `"vault_credential"` for all three.